An eval that started out with only latency and refusal columns can still gain a cost column. Take an eval of a Claude app built with `/claude-api build-eval`, where the owner passed on cost while choosing what to track and now wants to see it. The request can be met by adding `cost_usd`, because the script that runs the cases has been logging two fields on each one no matter what was chosen: `model` and `usage`.